Before approving a new tool for his marketing team, an operations lead named Tunde wants a plain inventory of what the ActiveCampaign plugin for Claude contains.

The plugin's Claude marketplace listing names thirteen items in three groups. The first group has six: `automation-builder`, `campaign-strategist`, `contact-operations`, `deals-crm`, `deliverability-advisor` and `reporting-analyst`. Each of these comes with a note on when to use it.

The second group is five slash commands, whose names begin with a forward slash:

```
/audience-health
/automation-audit
/campaign-report
/deal-pipeline-review
/weekly-digest
```

Two more items complete the set. `data-operations` performs bulk contact operations, and `marketing-planner` writes multi-step marketing plans without executing them. Tunde can record the total as six, five and two.